A newly promoted workspace admin at a university research office has heard from a colleague that there is a report showing how often Claude runs each skill in their Slack channels. He has clicked around for a while and hasn't found it.

The report is the Skills view in Claude Tag analytics, a beta that Anthropic announced on October 26, 2026. There are two ways to reach it. He can open Analytics and find the Skills view there, or he can go to admin settings and follow the Usage links. Either route leads to the same view, which shows runs for each attached skill and which skills go unused.